**Why Claude's simulator tools can be off**

Where an organization's managed settings require the Claude Code sandbox, Claude's tools for the desktop app's iOS Simulator pane can be unavailable, because the key that permits them has no value by default. Allowing them means adding this to `managed-settings.json`:

```json
{
  "allowMobileSimulatorToolsOutsideSandbox": true
}
```

No value other than the Boolean `true` activates `allowMobileSimulatorToolsOutsideSandbox`. Once it is on, the sandbox doesn't contain builds and apps launched with those tools. The desktop app reads it (Claude Desktop v5.1231.0 or later); the terminal CLI doesn't.